# How to configure and build the Zoom plugin's LLM-powered Team Chat bot

The Zoom plugin, a partner-built Claude plugin in the anthropics/knowledge-work-plugins GitHub repository, includes a use case called "AI-Powered Team Chat Bot with LLM Integration." It describes a Zoom Team Chat bot that passes user messages to a large language model (LLM), Claude or GPT, and acts on the reply.

## Fill in the environment

The use case gives this template:

```bash
# Team Chat (from zoom-team-chat skill)
ZOOM_CLIENT_ID=
ZOOM_CLIENT_SECRET=
ZOOM_BOT_JID=
ZOOM_VERIFICATION_TOKEN=
ZOOM_ACCOUNT_ID=

# LLM Integration
ANTHROPIC_API_KEY=    # or OPENAI_API_KEY

# Server
PORT=4000
```

The first five variables come from zoom-team-chat, the plugin's primary skill for chatbot functionality. The LLM needs a single key: `ANTHROPIC_API_KEY`, with `OPENAI_API_KEY` named as the alternative. Only the port arrives with a value already set, which is 4000.

## Build in the recommended order

1. Get the basic chatbot working first.
2. Connect the LLM.
3. Implement intent parsing, which means reading the LLM's reply to decide what the user wants done, such as creating a meeting.
4. Add the REST API calls for meetings.
5. Test the flow from end to end.
6. Deploy to production.

Intent parsing comes after the LLM step because it works on the text the model returns. Production deployment is last, after the whole path from chat message to response has been tested.